# How to require confirmation before a model switch in Claude Code

Use a `PreModelSwitch` hook, which needs Claude Code v2.1.251 or later and runs before a switch requested by the user or a client takes effect.

**1. Read the size of the conversation.** The hook input includes `context_tokens`, a number giving the tokens that the next request will re-send as its prompt. Claude Code computes it from the last response in the main conversation by combining input, cache read, cache creation, and output tokens. Expect `0` when no response has arrived yet.

**2. Return an `"ask"` decision.** Place `permissionDecision` and `permissionDecisionReason` inside `hookSpecificOutput`, the same arrangement that `PreToolUse` hooks use. This output quotes the count taken from `context_tokens`:

```json
{
  "hookSpecificOutput": {
    "hookEventName": "PreModelSwitch",
    "permissionDecision": "ask",
    "permissionDecisionReason": "Switching now re-sends about 180k tokens to the new model. Continue?"
  }
}
```

**3. Know the other two values.** `"deny"` cancels the switch. `"allow"` lets it through and also skips the confirmation that Claude Code shows while the prompt cache is warm. The event does not accept `"defer"`, `updatedInput`, or `additionalContext`.

**4. Write the reason for its audience.** With `"ask"`, the reason text appears in the confirmation prompt. With `"deny"`, the user sees it as the explanation for the block, or a `set_model` request gets it back as the error. With `"allow"`, Claude Code ignores it.

**5. Check where the switch can be confirmed.** The prompt can appear only for `/model` in an interactive session. Everywhere else, including `/config`, `set_model` requests, and non-interactive runs with the `-p` flag, Claude Code handles `"ask"` as a refusal.